**One of the helper agents that my main agent delegates to is about to be archived. Will the schedule on the main agent survive?**

The deployment survives, but it stops firing until you repair it. If the agent behind a Claude Managed Agents scheduled deployment (beta) references an archived subagent, the next trigger records a failed run with `error.type: "agent_archived_error"` and pauses the deployment. Recovery takes three steps in order:

1. Update the agent to remove or replace the archived subagent.
2. Update the deployment, passing the same agent ID again in `agent`, which moves it to the agent's latest version.
3. Unpause it, in Python with `client.beta.deployments.unpause(deployment.id)`.

Step 2 is required because a deployment keeps its agent version even when the agent changes.